**Help with contacts, conversations and scheduling in MakeBox CRM**

Assistance with contacts, conversations, scheduling and opportunities, along with supported workflows, is offered by one item in the AI CRM by MakeBox plugin, which is listed in the Claude marketplace. That assistance applies within a MakeBox CRM (customer relationship management) location that has been authorized. The item appears last under the listing's "What's included" heading, as `ai-crm-operator`.